"What's new in Claude Code" was a session at Code w/ Claude 2026. It ran as a twenty-minute summary of new developments in Claude Code and addressed three points: what shipped, why it was built, and how to get started. The session was recorded, and the recording is available to watch.